**`No shell command in <name> was run`**

`No shell command in <name> was run` is a Claude Code message about a skill's shell commands, the ones written as `` !`<command>` `` in `SKILL.md` so that their output is inserted before Claude reads the skill. It means that one of those commands contains a character the tool doesn't accept. The fix is to locate that character and remove it. Claude Code's error reference explains how to find it.